**Can I word my own message for desktop actions that get skipped after a failure? Something friendlier like "skipped due to error"?**

Use the exact text instead. With the beta computer toolset in the Claude Python and TypeScript SDKs, once a computer call fails, the tool runner answers that turn's later computer calls with:

```
Not executed: an earlier computer action in this turn failed.
```

If the tool runner drives your loop, this happens without extra code. In a loop you write yourself, answer each skipped computer call with that string, character for character. Skipped browser calls get a different text, so an agent that uses both toolsets shouldn't reuse this one for them.